**Long videos and changed notes in Slack threads with Claude**

Sharing a long video in Slack could lead Claude to ask for a smaller version, and an ongoing thread could leave Claude following notes that were outdated or removed. Claude Code 2.1.359 (January 5, 2027) eased both problems. Much larger files became downloadable in most cases, and a change to a channel's memory began often triggering an instruction to reread it, although that instruction sometimes comes after a delay. These changes were made to Claude Tag.